**How do I create an enrollment link if I use Microsoft Foundry?**

*We have a Microsoft Foundry deployment hosted on Anthropic. I expected to call `action_urls` against Foundry to make a Verification Portal link for a customer. Will that work?*

It won't, because `POST /v1/user_profiles/{id}/action_urls` is not available on Microsoft Foundry. For a Foundry deployment hosted on Anthropic, create the enrollment link from the Claude API organization that created the user profile, the record identifying that end customer's traffic. From that organization, put the profile's ID in the path and set `action.type` to `enroll_end_user` in the body. Give the resulting link to the end customer so they can link the profile to their own Anthropic organization in the Verification Portal.